An IT administrator is asked to set up a context gauge on a colleague's laptop and wants the prerequisites before touching anything. For Token Weather, the Claude Code mod in anthropics/claude-code-playground, the list has two items. The first is Claude Code 2.1.287 or later, the versions where mods load by default. The second is a terminal, since the mod draws on the `AbovePrompt` component (the band above the prompt), and that component is drawn on the terminal surface only. There are no environment variables to set and nothing to configure.

Two other version numbers appear in the README and describe the mod's history rather than its requirement: Token Weather was built and tested on Claude Code 2.1.280, and `claude plugin validate` passes on 2.1.285.